**Q: I assumed an automated grader needs my RAG system's answer to match the reference almost word for word. Is that how the Claude Cookbook example scores things?**

No. In the recorded end-to-end evaluation of the Claude Cookbook guide "Retrieval augmented generation" (July 2, 2024), the judge, Claude 3.5 Sonnet, looked at substance. It marked a generated answer correct when the answer captured the meaning of the reference answer. Different wording did not count against it, and neither did extra detail, on two conditions: nothing contradicted the reference, and no critical information was missing. One answer about evaluating sentiment analysis models added metrics absent from the reference, such as response time and percentage of non-toxic outputs. The judge treated these as elaboration and still returned `<is_correct>true</is_correct>`.